**`BetaPluginMarketplace` object**

`BetaPluginMarketplace` is the object type in the `data` array returned by the Claude API's List Plugin Marketplaces endpoint for Claude Enterprise organizations. Its `type` is always `plugin_marketplace`, and its `id` starts with `marketplace_`. `created_at` is an RFC 3339 timestamp. `owner` is either the organization or the member whose personal marketplace it is. `name` never changes during the marketplace's lifetime. A partial example:

```json
{
  "id": "marketplace_01HxQ3v9KpZ2mTn8RwLc4Ys7",
  "created_at": "2026-03-14T09:26:53.589793Z",
  "name": "engineering-tools",
  "owner": {
    "type": "organization"
  },
  "type": "plugin_marketplace"
}
```